**Q: In Anthropic's demo with the hypothetical retailer, which of leadership's four theories about slower growth did Opus 5.5 pick?**

None of them. Claude Opus 5.5 found that the data didn't support any of the four theories, though one couldn't be fully ruled out. It then proposed an explanation that nobody had raised: new stores had opened too close to existing ones and were drawing sales away from them. According to Anthropic's November 12, 2026 account, the pattern was a little unclear with stores listed by city and became clear once they were filtered by proximity to a new store. Claude backed the finding with a regression of the sales impact against that distance.